**The `compact_boundary` system message (Claude Agent SDK)**

`compact_boundary` is the subtype of a system message that reports the result of compaction, the summarizing of older conversation history. The Claude Agent SDK yields it only when compaction ran. Its `compact_metadata` contains `pre_tokens`, the token count before compaction, and `trigger`, which reads `manual` when you sent the `/compact` command yourself. Printing a completion line and both fields gives output like this:

```text
Compaction completed
Pre-compaction tokens: 1842
Trigger: manual
```